A concert promoter had a signed deal with a venue until a rival, aware of that deal, talked the venue into backing out. The promoter's attorney wants to pursue the rival, who was never a party to the agreement. In Anthropic's litigation-legal plugin, the claim-chart skill's element templates cover this as tortious interference with contract. The baseline comes from Restatement (Second) of Torts § 766 and CACI 2201, CACI being California's pattern jury instructions.

Five elements make up the baseline: a valid contract between the plaintiff and a third party, the defendant's knowledge of the contract, the defendant's intentional acts designed to induce breach or disruption, actual breach or disruption, and damages. Here the venue is the third party and the rival is the defendant. The jurisdiction's own pattern instruction or statute controls, so the attorney confirms the elements before mapping evidence to them.